**Q: I took it that Anthropic's five-level adoption ladder only applies to business users in Claude Cowork, and engineers have no equivalent. Is that so?**

That reading is mistaken. According to the maturity model in Anthropic's guide "Deploying Claude across your organization," engineers follow the same progression, and Code is where it happens for them. The model divides things this way: chat is everyone's Level 0, Claude Cowork is where Levels 1 through 4 happen for knowledge work, and Code hosts the same climb for engineering. For Cowork, those upper levels are building something, turning a task into a skill, bundling and scheduling skills, and creating a plugin for every department.